**Key-level merging of `metadata`**

`metadata` is merged one key at a time when an agent in Claude Managed Agents (beta) is updated. A key in the request is added if it is new and updated if it exists. A key absent from the request is preserved. A key whose value is `null` is deleted. This Python call, with `client` as the SDK client and `agent` as an existing agent, deletes `team` and leaves every other key in place:

```python
client.beta.agents.update(
    agent.id,
    metadata={"team": None},
)
```